A sales audience has no need for enterprise value or beta, so the S&P Global plugin's Sales / Business Development tear sheet leaves both off the single band atop its page. Public companies get ticker and exchange, market cap, and fiscal-year earnings per share (EPS) or EPS guidance there; private ones do not. The remaining fields are a large bold company name, headquarters, industry/sector, employee count, latest yearly revenue to the nearest $B or $M, revenue guidance where earnings data has it, and one key number such as EBITDA margin or adjusted EPS. This band is called the Company Header.